# Troubleshooting: browser actions keep running after a failure

**Applies to:** the beta browser toolset in Anthropic's Python and TypeScript SDKs, when you answer Claude's calls in your own loop without the SDK's tool runner.

**Symptom.** One response contains several browser calls, such as a `navigate` followed by a `left_click`. The navigation fails, yet your loop still performs the click.

**Cause.** The loop hands every call to the toolset regardless of earlier results. The browser use tool requires execution to halt at the first failed call of a turn, and in a manual loop your code enforces that rule.

**Fix 1: notice the failure.** Here `browser` is your toolset instance and `call` is a `tool_use` block. The signal is the result's `is_error` field.

```python
result = browser.tool_result(call)
failed = bool(result.get("is_error"))
```

```typescript
const result = await browser.toolResult(call);
failed = result.is_error === true;
```

**Fix 2: answer the remaining calls without executing them.** A skipped call still gets a `tool_result`, which you build yourself. In Python:

```python
{
    "type": "tool_result",
    "tool_use_id": call.id,
    "toolset_name": call.toolset_name,
    "content": "Not executed: an earlier action in this turn failed.",
    "is_error": True,
}
```

**Check before closing the issue.**

- The content reads exactly "Not executed: an earlier action in this turn failed." A paraphrase doesn't meet the requirement.
- `is_error` is true on each skipped answer.
- `toolset_name` is copied from the call being answered.
- The failed call keeps the result that the toolset produced. Only the later calls get the fixed text.
- `failed` starts as false for each new turn, since the rule covers the calls within one turn.

The tool runner answers skipped calls with this same text and these same fields.